**What sets `desktopHome` to `standard` or `off`**

In a Claude Desktop 3P configuration managed with the Enterprise Admin Console, `desktopHome` takes the value `standard` or `off` from a control under **Allowed surfaces** on the **Organization settings > Desktop 3P > Capabilities** page. That control is the **Unified Claude** switch, which governs the experience that joins chats and longer tasks. Click **Save changes** after flipping it. To set it differently for one group, use the separate switch in that group's permission policy.